**Pre-launch checklist for an agent that uses Claude API message threads**

Use this list before shipping code that writes the `thread` field by hand. A message thread is a short-lived, server-side copy of a conversation: a create request sends everything once, and continue requests send only new messages. The feature is in beta on the Claude API, Claude Platform on AWS, Claude Models on Google Cloud (Anthropic managed) and Microsoft Foundry.

- [ ] **The beta header is on all requests.** The create request and each continue request send `message-threads-2026-08-12`. In the Python SDK, pass `betas=["message-threads-2026-08-12"]` to `client.beta.messages.create(...)`. No code path adds or removes a beta partway through a thread, because the set of betas cannot change.
- [ ] **The top-level `cache_control` never varies.** A value such as `{"type": "ephemeral"}` asks for prompt caching on each turn. It is a fixed field, meaning that every request repeats the create request's value.
- [ ] **Cache monitoring allows for short conversations.** Nothing is cached until the full conversation, counted together with `system` and `tools`, reaches the minimum cacheable length.
- [ ] **`container` is resent.** The API does not store the container `id`, so each request that uses a container includes the `container` field. The `skills` inside it match the create request.
- [ ] **`fallbacks` is decided once per thread.** If the agent uses server-side fallback, the field goes on every request of the thread. If it does not, the field goes on none.
- [ ] **The team knows whether Resumable Messages is enabled.** When a request enables that beta, other steps apply after a `max_tokens`, `server_timeout` or `pause_turn` stop. The ordinary way to resume a `pause_turn` stop, a continue request with `"messages": []`, should not be assumed for such requests.